Take a Claude Managed Agents agent on `claude-opus-5-6` that is set to `high` effort. Updating it with the first body below leaves it at `high`, since the model has not changed. Updating it with the second moves it to `claude-opus-5-5` at that model's default level, and the earlier setting is not carried over.

```json
{"model": {"id": "claude-opus-5-6"}}
```

```json
{"model": {"id": "claude-opus-5-5"}}
```

Both outcomes come from how `POST /v1/agents/{id}` treats an omitted `effort`: kept for the same model `id`, reset for a new one.